**Shortening and lengthening are not symmetric**

Cutting retention from two years to one immediately hides activity older than one year from the Compliance API's local session endpoints, which serve Claude Enterprise sessions on users' machines. Raising it from one year to two does not recover a message that was captured under the one-year setting and has since expired, since every message is stored for the period in force at its capture. The setting behind both effects is the organization's custom conversation retention period.